A release engineer builds everything through automated jobs on GitHub, and she wants those jobs to have their own identity in the company's Anthropic organization. The Anthropic Terraform provider, which manages an Anthropic organization as code, includes an example for this case: `federated-ci`, in `examples/organization/federated-ci/` of the anthropics/terraform-provider-anthropic repository. Applying it creates a workspace and a service account that GitHub Actions workflows can act as.

The credential requirement is narrower than for the organization `quickstart` example. `federated-ci` lists only an `org:admin` profile, while `quickstart` also accepts an Admin API key. Once her `org:admin` profile is set up, she changes into the example's directory, sets `TF_VAR_organization_id` to her organization ID, and runs `terraform init` followed by `terraform apply`. The provider is public beta software, so future breaking changes may mean updating the configuration.